To search biomedical literature from Claude Code, start outside it: the connection is made in Claude first, and Claude Code must be signed in with the same Claude account. The `/login` command switches accounts, and a restart of Claude Code follows the sign-in. Running `/mcp` afterwards brings up a list with a claude.ai section; if the entry is missing there, the "Show unused connectors" option at the end of that section is the thing to select. The entry you are checking for is the PubMed connector.